The Sim Francisco team, second at the Claude Opus 4.8 Build Day hackathon, advised builders not to settle for the first approach that works, especially when it is expensive. Their first version made a separate inference call (a request to the model) for each of 10,000 synthetic residents, which got costly. "Over time, Claude ran an evolutionary clustering algorithm it created itself," said Tejas Prabhune, batching residents into about 300 representative personas. The grouped version held the same accuracy against Kalshi, Polymarket and historical results while cutting inference cost by 10 to 100 times.